**Decision Guide: Ranked List or CRM-Signal Order**

The lead-triage skill in Anthropic's Small Business plugin gives each HubSpot lead a composite score from 0 to 100, and it tells Claude to make one check before presenting any ranked list. According to the skill's scoring reference, a CRM with no logged engagement gives every lead the same score, such as ten leads with ten composites of 0. Sorting identical numbers yields an arbitrary order, and the reference calls presenting that as a priority list worse than saying nothing.

**The test:** subtract the bottom composite from the top composite.

**If the gap is 10 points or more,** the flat-score rule does not apply.

**If the gap is less than 10 points,** the scoring model has not separated anything. Claude is to tell the owner so, in words like these:

> *"These leads score almost identically — your CRM has no logged emails, calls, or site visits for them, so the engagement and fit signals are all empty. Here they are ordered by what the CRM does know."*

The leads are then ordered by a six-step ladder of CRM fields:

1. `hs_lead_status`: `NEW` before `IN_PROGRESS` before empty
2. `hs_is_unworked` = `true`, meaning nobody has touched the lead yet
3. `hs_buying_role`: contains `DECISION_MAKER`, then `CHAMPION`, then the rest
4. `jobtitle`: seniority words (VP, Director, Head, Chief, Owner, Manager)
5. `num_associated_deals` ≥ 1, meaning pipeline is already attached
6. `createdate`: newest first

**Presentation rule:** ladder order is never shown as a score. The list carries the label "ordered by CRM signal," and the numeric score column is removed entirely so the owner is not reading precision that does not exist.